Picture a script that assembles every batched Claude request with a mistake in its message structure. The validation errors for that mistake come back only after the whole batch has finished processing, so the developer waits through the run to see them. A quick test avoids the wait: take one request with the same shape and try it against the Messages API before building the batch. The delay comes from the Message Batches API validating each request's `params` object (its Messages API parameters) asynchronously.